A reviewer saves a response at 10 a.m., looks at the Safety Case file at 3 p.m., and finds `status.type` unchanged at `open`. In Enterprise Frontier Safeguards (beta), five hours is too early to suspect an error. A Safety Case is Anthropic's request to investigate a set of messages, and Anthropic collects file-based answers through a scheduled check of the `review-responses/` prefix in the Case bucket. The status becomes a reason to inspect the response file once a day has passed.